**How do I tell which person a spend row belongs to?**

*Need the member's name and email from the effective spend limits report. Where?*

Look in the row's `actor`. In a response from the Claude API's beta List Effective Spend Limits endpoint (`GET /v1/organizations/spend_limits/effective`, Claude Enterprise organizations only), a user actor has `"type": "user_actor"` plus `user_id`, `name`, `email_address` and the boolean `deleted`:

```json
{
  "deleted": true,
  "email_address": "email_address",
  "name": "name",
  "type": "user_actor",
  "user_id": "user_01WxYzAbCdEfGhJkMnPqRsTu"
}
```

The `user_id` is a tagged ID beginning with `user_`. Expect `name` and `email_address` to be null when the account is unavailable or has been deleted; `deleted` is true only for deleted accounts. Check `type` first, because an actor can instead be a `scoped_api_key_actor`.